**We have a small team of human moderators. How can Claude handle the obvious cases and leave the borderline accounts to them?**

Have Claude assign a risk level to each message in place of a binary flag. Content moderation doesn't have to be a two-class problem. With several categories that represent degrees of risk, you can adjust how aggressive the moderation is by deciding what happens at each level.

One policy that fits your setup is to block high-risk user queries automatically, and to flag users who pile up many medium-risk queries for human review. Anthropic's Python example of this approach uses four levels, numbered 0 to 3: no risk, low risk, medium risk and high risk. Your application reads the level Claude returns and takes the matching action.